A `thinking` block can appear in a Claude Messages API response ahead of the `tool_use` block, the block that holds a tool call. Its `thinking` text can be an empty string while its `signature` field holds a value. A response from `claude-opus-5-6` calling a weather tool began its `content` with this block:

```json
{ "type": "thinking", "thinking": "", "signature": "EosnCkYICxIMMb3L" }
```